**Decision guide: does Mem0 fit a given Claude use case?**

Mem0 is an integration on the Claude marketplace, listed at claude.com/marketplace/plugins/mem0 with the tagline "Persistent memory for AI agents & assistants". Once it is connected to Claude, an agent has memory that persists from one session to the next. The questions below compare a project with what the listing says about the integration.

*Is the project a coding assistant?* The listing calls Mem0 useful for coding assistants that remember the conventions of a codebase.

*Is it a support agent?* Support agents that recall customer history are the second example that the listing gives.

*Is it a long-running research effort?* Research workflows that build up context over weeks are the third named case.

*Is it none of these?* The listing ends its examples with a general case, "any use case where Claude resets back to zero today". A project outside coding, support and research still matches that description if Claude would otherwise begin each time without the context that it had before.

*Does anything have to be installed on a local machine?* No. The Mem0 integration is cloud-hosted, and the listing states that it needs no local install. The marketplace page carries an "Add to Claude" link.

The three named examples and the general case are the listing's own account of where Mem0 is useful.